While improving a Claude-powered SQL-writing assistant, a developer points a helper agent at the whole folder of run logs and asks what went wrong. Its suggestions quote cases that were supposed to stay unseen.

The cause is that the eval runner writes a trace for every case, held-out test cases included. In hill-climbing with Claude Code, the analyzer subagent, which reads transcripts and proposes changes, must therefore never be handed the `traces/` directory. It receives an explicit list of the previous round's files matching this pattern:

```
vN/traces/<id>_rep<k>.json
```

Only paths whose `<id>` appears in `_state.json.train_ids`, the recorded ids of the train split, belong on the list. Copying those files to a scratch directory works as well. The developer also tells the analyzer not to read anything else under `traces/`.